Pointing an old install at chart 3 may look like a shortcut, but for some Claude Enterprise MCP tunnels it must never be done. Argo CD and `helm template` would let chart 3 replace the old install without stopping it. These tunnels can't be upgraded in place at all, so they get replaced by a new tunnel and are kept running in the meantime. They are identified by the banner "This is a beta tunnel" in **Organization settings > Tunnels**.